**Q: I assume I need to generate API keys for Amplitude and Mixpanel before Claude in Chrome can read my data. Where do I enter them?**

You don't need any, so there is nothing to enter. Claude in Chrome relies on browser use, meaning that it navigates the analytics tools in your browser, through the sessions you already have open. If you are logged into Amplitude and Mixpanel in Chrome, Claude can access the same dashboards and reports that you see there. There are no API keys to create and no integrations to configure. Your setup consists of installing the extension, logging into the tools and describing the metrics you want pulled.